On Saturday afternoon, a retired teacher in Nantes notices that her glasses frame has snapped. Before crossing town to an optician, she wants to know whether the shop is open, what other customers thought of it and how to reach it. She would prefer to avoid hopping between several websites to collect those answers.

According to its Claude marketplace listing, the pagesjaunes plugin lets users check these things for French businesses. The listing names opening hours, reviews, photos, contact details and practical information, and presents them as a way to make the right choice quickly.

The listing also claims that everything from search to getting in touch happens "without leaving the conversation". In her case, that would mean looking for an optician, checking its hours and reviews, and finding its contact details within one Claude conversation that has pagesjaunes added.